A company ships a document-review product built on Claude Managed Agents and installs it differently for each customer. One customer runs on Amazon Bedrock, another on its own Managed Agents server. The developer wants one shared setting that lets the agent keep chatting during slow lookups.

The feature for that is async tools, enabled with `async_tools={"type": "enabled"}` at session creation, but it can't be switched on everywhere. Leave it off in these cases:

- The session is on Amazon Bedrock.
- The session is on a self-hosted Claude Managed Agents server.
- The model doesn't support async tools.

A self-hosted server is not the same thing as a self-hosted sandbox, so the developer should confirm which one a customer really has. The shared code should add the field only for installs outside these three cases and omit it for the others.